A chamber of commerce program director is planning next year's member events and wants a first-hand account of how ordinary business owners react when someone sits them down with AI tools. She would like something from a company that actually met those owners in person.

One such account is "What 1,000 small business owners taught us about AI," an article on claude.com dated September 10, 2026. Its author is Lina Ochman, Head of U.S. SMB at Anthropic; SMB refers to small businesses. In it she shares what she learned during the Claude SMB Tour, a series of free, half-day workshops attended by more than 1,000 owners and operators, and describes what is next for the program. The piece is filed under Perspectives, concerns the product Claude for Small Business, and lists a reading time of 13 minutes.